**Q: New here. My Managed Agents worker expects a value that starts with `sk-ant-oat01-`. What is it, and where does it come from?**

That's the environment key, which authenticates your worker to the queue of a self-hosted environment (beta). First create the environment, either on the Claude Console's Environments page by selecting **Self-hosted** under **Hosting**, or with the Python SDK:

```python
client = anthropic.Anthropic()

environment = client.beta.environments.create(
    name="self-hosted", config={"type": "self_hosted"}
)
print(environment.id)
```

Then open the environment in the Console and click **Generate environment key**. The API can't create this key, even for environments made through the API. Console-generated keys also don't work if you use Claude Managed Agents through a cloud platform, where the worker authenticates with that platform's credentials.